Tomás is building an internal dashboard with "Next" and "Previous" buttons over his company's list of Workspaces. His first draft downloads everything and slices it in the browser, which he would like to stop doing.

The List Workspaces endpoint of the Claude API (`GET /v1/organizations/workspaces`) supports cursor pagination. A cursor is the ID of an object that marks a position in the list. The optional `after_id` query parameter returns the page of results immediately after that object, which suits the "Next" button. The optional `before_id` parameter returns the page immediately before it, which suits "Previous".

```bash
curl "https://api.anthropic.com/v1/organizations/workspaces?after_id=wrkspc_01AbCdEfGhJkLmNpQrStUvWx" \
    -H 'anthropic-version: 2026-10-21' \
    -H "Authorization: Bearer $ANTHROPIC_API_KEY"
```

One exception affects his design. If Tomás adds the `user_profile_ids[]` filter, `before_id` isn't accepted, so a filtered view can only page forward with `after_id`.